The prompt of a Claude-powered sheet-music assistant has gained a new paragraph on transposing for clarinet in each of the last three rounds. The transposition cases in the eval score exactly as before. A fourth paragraph is half written.

In eval hill-climbing (`/claude-api hillclimb`), the change-and-rerun loop against a fixed eval, adding content for a feature that has not moved in three rounds is called grinding at a wall. Missing guidance may not be the cause at all. Three other causes get examined first. The grader may be at fault, perhaps marking correct transpositions wrong. The harness that runs the cases may be at fault. Or the failure may be structural, something that more wording does not address. The fourth paragraph is worth writing only after these have been ruled out.